One alert fires for every failed lookup in a daycare chain's Slack administration bot, and the on-call developer can't tell typos from channels that simply aren't the company's. She wants separate messages for staff.

The status code from the Claude Tag API, a beta for Claude Enterprise organizations that manages Claude Tag in Slack, supplies the split. An `id` that isn't a valid identifier of its kind returns `400`. A valid channel `id` (prefix `slch_`) or workspace `id` (prefix `slws_`) returns `404` when it names none of the organization's channels or workspaces.

Her bot can say "check the ID's format" for the first and "not one of ours" for the second. One caution applies: a request missing `anthropic-beta: experimental-claude-tag-2026-10-21` also returns `404`, and does so on every call.